**Are Fable, Mythos and Haiku left out of streamed thinking summaries?**

*Q: Every snippet I've come across uses an Opus model, so I took it that this was an Opus and Sonnet perk. We route some traffic to Haiku and are trying Fable and Mythos. Any luck there?*

All three families have supported models. Streaming a summary of Claude's thinking, which you request by setting `display` to `"summarized"` inside `thinking`, works with these nine IDs:

- Fable: `claude-fable-5-2`, `claude-fable-5-1` and `claude-fable-5`
- Mythos: `claude-mythos-5-2`, `claude-mythos-5-1`, `claude-mythos-5` and `claude-mythos-preview`
- Haiku: `claude-haiku-5-5` and `claude-haiku-4-5-20251001`

Anthropic's Python example happens to use `claude-opus-5-6`, but support is wider than that. The feature's status is stable.